New hires at a regional bank ask Claude how to book leave or which form covers travel expenses, and the answers are general rather than specific to the bank. The knowledge manager's workaround has been telling people to find the right policy document first and paste it into the chat.

Enterprise Search, a Claude Enterprise feature, is designed for this. It connects an organization's internal knowledge bases and documents to Claude so that Claude gives organization-specific answers. With the bank's knowledge base and policy documents connected, an employee's question about leave can be answered from the bank's own material. Enterprise Search supports various file formats and integrations, which matters to her because the bank's knowledge lives in more than one kind of document.